IDs for plugins, versions and marketplaces are shared between the Claude Enterprise Plugins API and the plugin events on the Compliance API Activity Feed: the value in an event is the same value that the API returns. The feed can refer to more marketplaces than the API lists, however. An event can name an unlisted marketplace, such as a marketplace of plugins that Anthropic publishes.